**Code with Claude and Code with Claude London: Extended, compared**

Anthropic ran two related developer events under the Code with Claude name, and they differed in purpose and audience. The company summarized the split in two short lines: Code with Claude is "where you hear what's new," while Code with Claude: Extended is "where you see it in the wild."

| | Code with Claude | Code with Claude London: Extended |
|---|---|---|
| Anthropic's one-line description | "where you hear what's new" | "where you see it in the wild" |
| Intended audience | Software developers, engineers and technical leaders building with AI | Only independent developers and early-stage founders |
| Relationship | The original event | A second event, dated 20 May 2026 in London |

The main event is designed to span a wide range of experience. According to Anthropic, people who are just getting started with Claude and people who are already experienced builders can both find sessions pitched at their level. Extended narrowed the audience to those working independently or running young companies, and its programme consisted of founder stories, builder deep-dives and laptops-open workshops from Anthropic's Applied AI team.

The second event existed because of attendance pressure on the first. Anthropic said that demand to attend Code with Claude in person went far beyond what it had expected. It added Extended as a second day so that a larger number of people could have access to the event experience.